**Missing macOS `/mnt/memory` setup: the chain of effects**

The macOS `/mnt/memory` preparation, a data-volume directory plus a `/mnt` link, is what allows a Claude Managed Agents self-hosted worker (beta) to mount memory stores on a Mac. Leave it out and three things follow. First, the worker cannot create the store's directory. Second, it fails the work item it claimed for the session. Third, the session remains idle, and no error event is emitted to signal what went wrong.